A mandatory opening handshake, and session state that lasted as long as the connection did: this was how a Model Context Protocol (MCP) client and server had to interact when the proposal to change it was written. Because initialization created state shared by the two sides, MCP was not stateless by default. The account comes from SEP-2575, "Make MCP Stateless" (created 2025-06-18), a Final proposal kept as a historical record that does not reflect later protocol changes.